No separate setup or extra permission grant is needed to see a connected tool's live interface in Claude. The permissions given at the time of connecting the tool are the ones used, and the interface is on by default whenever the connector is enabled. After picking a connector in the Connectors Directory, connecting it and authenticating, a user asks Claude about something it handles, and the interface shows up on its own when relevant. This applies to interactive connectors, identifiable in the directory by the "Interactive" badge.